Code already written to save Claude's code execution files works unchanged once Agent Skills are added to the request. A presentation from a skill such as `pptx` appears as an ordinary generated file in the code execution result blocks of the Messages API response. A program using the Anthropic Go SDK reads the `FileID` values from those blocks and fetches each one with `client.Files.Download`.

```go
var fileIDs []string
for _, block := range response.Content {
    switch b := block.AsAny().(type) {
    case anthropic.BashCodeExecutionToolResultBlock:
        if b.Content.Type == "bash_code_execution_result" {
            for _, output := range b.Content.Content {
                fileIDs = append(fileIDs, output.FileID)
            }
        }
    case anthropic.CodeExecutionToolResultBlock:
        for _, output := range b.Content.Content {
            fileIDs = append(fileIDs, output.FileID)
        }
    }
}
// for each id: client.Files.Download(ctx, id, anthropic.FileDownloadParams{})
```